Diego runs the observability stack at a fintech startup and already has an OpenTelemetry collector. He was about to script exporter settings onto every developer laptop so that Claude Code data would reach it.

Claude apps gateway handles this, because it is an authenticated relay for OTLP, the OpenTelemetry protocol. Diego sets `telemetry.forward_to` together with `listen.public_url` in the gateway's configuration. The gateway then pushes the OTEL exporter settings to connected Claude Code clients and forwards their OTLP traffic verbatim to every destination he lists.

A destination receives only metrics by default. Logs and traces need further `telemetry` configuration, described in the gateway's `telemetry` reference. Setting `telemetry.forward_to` also turns on client telemetry, which is otherwise off, and interactive clients display a security approval dialog for the settings.